# Questions and answers on Zoom breakout rooms for app developers

The answers below reflect the breakout room guide in the Zoom plugin, a partner-built Claude plugin in the anthropics/knowledge-work-plugins repository.

**Can an app create breakout rooms itself?**

The guide says it can, from its backend, through the Zoom REST API, which also serves to manage the rooms. Creating them needs the `meeting:write` scope. The guide's example is this request:

```javascript
const response = await axios.post(
  `https://api.zoom.us/v2/meetings/${meetingId}/batch_registrants`,
  {
    rooms: [
      { name: 'Room 1', participants: ['user1@example.com'] },
      { name: 'Room 2', participants: ['user2@example.com'] }
    ]
  },
  { headers: { 'Authorization': `Bearer ${accessToken}` } }
);
```

Each object in `rooms` gives a room's `name` and lists its `participants` by email address. The access token travels in the `Authorization` header as a bearer token.

**How does a Zoom App notice that a user has switched rooms?**

The Zoom Apps SDK has an event for it, `onBreakoutRoomChange`, which fires when a user moves between rooms. An app registers a listener with `zoomSdk.addEventListener('onBreakoutRoomChange', handler)`, where `zoomSdk` is the SDK object and `handler` is the app's function.

**How are one room's notes kept apart from the shared agenda?**

The guide uses two kinds of key. State that is specific to a room, such as discussion notes, goes under `room:${meetingUUID}`, where `meetingUUID` is the per-room identifier. Global state, such as an agenda shown in all rooms, goes under `meeting:${parentUUID}`, where `parentUUID` refers to the original meeting.